**What happens behind the command?**

A developer on a research team's tooling desk is reviewing what the analysts have installed. One of them keeps using a shortcut that produces lists of stock ideas, and the developer wants to know what instructions Claude actually receives when it runs.

The shortcut is `/screen`, from the equity-research plugin in anthropics/financial-services, Anthropic's repository of agents, skills and data connectors for financial-services work. Its central instruction is one sentence:

```
Load the `idea-generation` skill and run quantitative screens or thematic sweeps to surface new investment ideas.
```

The command therefore tells Claude to do two things. First, Claude loads the `idea-generation` skill. Second, it runs quantitative screens or thematic sweeps, with the stated purpose of surfacing new investment ideas. To understand the screening in more depth, the developer should look next at `idea-generation`, since that is the skill the command names.